**Our model gateway expects `X-Gateway-Auth: Bearer <credential>`. After I pointed self-hosted Claude Managed Agents at that header, the word "Bearer" vanished. Bug?**

That's the defined behavior. Out of the box, the server sends the gateway credential in `Authorization` with the scheme `Bearer`, where the scheme is the word placed before the credential. That default belongs to `Authorization` only. Under any other header name, the default is no scheme, so the credential goes out alone. Set both values to get what your gateway expects:

```yaml
inference:
  credentials:
    send_as:
      header: X-Gateway-Auth
      scheme: Bearer
```

The matching environment variables are `CMA_INFERENCE__CREDENTIALS__SEND_AS__HEADER` and `CMA_INFERENCE__CREDENTIALS__SEND_AS__SCHEME`. These settings apply only with `inference.provider: gateway`.